The lead of a recruiting-platform team opens the console for self-hosted Claude Managed Agents and sees three flagged sessions from a candidate-scheduling agent. The morning alert email mentioned only one, and he suspects that mail delivery is dropping messages.

The gap more likely comes from risk levels. Risk detection treats the two levels differently:

- **High risk:** the session is flagged and, if email is set up, is included in the email after a daily check. It also counts toward automatic pause, in which risk detection pauses the agent, if the session was created in the last 24 hours.
- **Medium risk:** the session is flagged, and no email goes out.

If two of his sessions are rated Medium risk, one emailed session is the expected result. To see medium-risk sessions, the team has to look at the flags directly.